Seeing `Errors detected in schema` while editing Claude Code server-managed settings on claude.ai (Claude for Teams or Claude for Enterprise) does not block saving. The flagged setting may be valid, because the editor's schema sometimes trails Claude Code releases, and Claude Code runs its own validation at load time. The admin first confirms that the underlined part is not a duplicate key and is a documented setting value or hook event. The button to use then is **Save with errors**.